To keep the credential on a server you operate, point a Swift app at a relay: a backend that attaches the credential itself, so that no key is built into the app. The relay may want to know who is calling, and the app can supply headers such as `X-App-Token` that accompany each request for that check. An empty dictionary, `[:]`, covers a relay with no such check. The beta Claude for Foundation Models package, which targets the OS 27 betas, expresses this as `auth: .proxied(headers:)` together with the relay's address in `baseURL`:

```swift
let model = ClaudeLanguageModel(
  name: .sonnet5,
  auth: .proxied(headers: [:]),
  baseURL: URL(string: "https://api.yourapp.com/claude")!
)
```